To let an infrastructure agent test a small Claude-powered script, a developer plans to drop the team's API key into the agent's environment. The same agent has destructive tools that need human confirmation.

With async tools turned on in a Claude Managed Agents session, the agent's scripts keep running while a call awaits confirmation, so this plan undermines the approval step. A script that holds a Developer API key or a Claude API access token can confirm its own tool call. Don't give the agent either one.

Teams that run a self-hosted worker have a second route to close. The worker's AWS or Google Cloud credentials let a script confirm its own call in the same way. Run tool calls in a place where they can reach neither those credentials nor the cloud metadata server.